Seven rounds into tuning a Claude-powered hiking-trail recommender, with some changes kept and some reverted, the developer wants to read the system prompt exactly as it ran in round 4. His workaround is to check out the baseline and apply the kept patches in order, and he keeps getting the sequence wrong.

Eval hill-climbing, the practice of changing an app round by round and re-scoring it on a fixed eval, avoids this with a snapshot. After each change is applied, the full post-change artifact (the system prompt, skill file, or whatever is being iterated on) is copied into the round's `vN/` directory, for example as `vN/skill.md`. The snapshot is saved in addition to the diff in `vN/change.patch`. To see round 4, he opens the copy in `v4/`, and no patches need replaying.